Supply chain attacks and the unacceptable risk of random JavaScript packages landing on corporate laptops shaped how Stripe approached AI coding tools. The company was looking for an assistant native to the command line that satisfied enterprise security requirements, and letting engineers install anything they liked was not an option. As Anthropic's customer case study describes it, these concerns at first held up Stripe's deployment of Claude Code.